**On Max, do Claude Mythos models get their own separate allowance once I'm in the Cyber Verification Program?**

They don't have a separate pool. On Max and Ultra plans, Claude Mythos and Claude Fable models share up to 50% of your weekly usage limit. That is one combined share for both model families, so time spent on Fable reduces what's left for Mythos.

The share isn't extra capacity either, since this usage also counts toward your regular usage limits.

Once you've used it up, you have two ways to keep working. You can continue with usage credits, provided they're turned on, or you can switch to another model.